A research computing administrator is asked to let a lab install an AI agent on a cluster login node. Her question is what stops it from contacting outside servers or deleting files unprompted. Claude Science answers with two mechanisms beneath its plans and approval cards.

One is an OS-level sandbox with deny-by-default network egress. Egress means outbound traffic, and deny-by-default means it is blocked unless granted.

The other is a human-approval broker, which gates seven kinds of action: code execution, network grants, host file access, deletions, MCP tools, remote compute and skill persistence. Her two worries map to network grants and deletions. Sending a job to bigger hardware falls under remote compute, so that is gated as well. Approval decisions can be reviewed or revoked from a single permissions screen.